**Worked example: reading one Access Transparency checkpoint**

Anthropic keeps an append-only transparency log (beta) for each organization that has Access Transparency enabled. A checkpoint is the short signed statement that commits to every entry so far. The Compliance API returns the latest one:

```bash
curl --fail-with-body -sS \
  "https://api.anthropic.com/v1/compliance/transparency_log/checkpoint" \
  -H "x-api-key: $ANTHROPIC_COMPLIANCE_ACCESS_KEY" \
  -H "anthropic-version: 2026-10-21"
```

The reply is `text/plain` rather than JSON, formatted as a C2SP signed note. These values are illustrative:

```text
axt.anthropic.com/25f6429a-3293-49bf-afed-cb312911554b
1207
C6C4HzGRqDNlbu54LWCvpDX0NcB5DRTmLcjM4u5vWUI=

— axt.anthropic.com/25f6429a-3293-49bf-afed-cb312911554b q83vATBFAiEAvL8m…(base64)…
```

Line one is the origin, `axt.anthropic.com/` followed by the organization UUID. Line two is the tree size in decimal, 1207 here. Line three is the root hash in base64. A blank line closes the body, and each key that signed contributes one line below it: an em dash (U+2014), the origin, then a base64 value.

Decoding that last value gives two parts. Its first 4 bytes are the `key_hash` of the signing key, which points to the entry in the verifier key set to check against. Everything after those 4 bytes is the signature.

The signed message is the note body, meaning all bytes before the blank line. In this example that is three lines, including the newline after the root hash.

How the signature is checked depends on the matched key's `algorithm`. For `ecdsa_p256_sha256`, it is an ECDSA P-256 signature in ASN.1 DER encoding, computed over the SHA-256 of the body. For `ml_dsa_65`, it is an ML-DSA-65 signature (FIPS 204) over the body itself, with an empty context string.